**What does Anthropic say Claude Code is for when it comes to old enterprise codebases?**

On its code modernization solution page, Anthropic presents Claude Code as "the agentic modernization tool for enterprise legacy systems." The stated purpose is to help leading enterprises modernize legacy codebases. Anthropic describes that help as assisting with scalable migration while maintaining business logic integrity. The claim therefore has two parts: the migration work can be carried out at scale, and the business logic in the older code stays intact as that code is modernized.